Priya sells logistics software, and before every first call she spends an evening with a dozen browser tabs open: her CRM, a news search, an annual report and her own half-finished notes. By morning she has plenty of material and no clear view of why the prospect should talk to her now.

Account research in Claude Cowork fits this job. It is a sales use case that produces a one-page brief on what changed at an account and where the seller fits. The brief draws on CRM history, public signals such as news and filings, and the seller's notes. Priya connects her tools (Salesforce and Google Drive, for example), points Claude at a folder on her machine that holds her account files, and asks for the brief. Claude reads from that folder and writes the finished page back into it.